A freight broker receives stacks of carrier rate sheets and wants one clean table from them. The current single agent fills its context by reading sheet after sheet. A Claude Managed Agents (beta) multiagent session, where a lead delegates to specialists in separate threads, also works as a pipeline of different roles. A fast extractor, for example on Claude Haiku 5.5 (`claude-haiku-5-5`), writes one JSON file per input document. A verifier checks each JSON file against the document it came from. The lead applies the corrections and writes the final table to `/mnt/session/outputs/`. Create the extractor and verifier with `client.beta.agents.create` in Python, then list their IDs in the `predefined_agents` of the lead's `multiagent` config. Files carry the work between stages, since the threads share the container's filesystem. They do not share conversation, so each task must name its input and output paths.